**After my MDM delivers the Claude Desktop `.mobileconfig`, do I need a script to copy it somewhere? Also, my console says "computer level" and "user level", and I don't see "machine profile" anywhere.**

You don't need a script. A `.mobileconfig` profile delivered by MDM ends up in the macOS Managed Preferences locations automatically, and Claude Desktop reads it from there. As for the terms, a machine profile is one that the MDM installs for the whole computer, which some MDMs label computer level. A user profile is one installed for a single user account, which those MDMs label user level. For Claude Desktop, choose computer level and deploy one machine profile to each Mac.